`asUnknown()` on a `JsonField` serves the case where an Anthropic Java SDK response property isn't of its documented type. A `JsonField` holds a property's raw JSON and comes from an underscore-prefixed method such as `_id()`. Mapping the result of `asUnknown()` with `convert(...)` tries to deserialize the value into a class you define, shown here as `MyClass`, and yields an `Optional<MyClass>`.

```java
import java.util.Optional;
import com.anthropic.core.JsonField;

JsonField<String> id = client.messages().create(params)._id();
Optional<MyClass> myObject = id.asUnknown().map(value -> value.convert(MyClass.class));
```